To get admin-chosen settings onto developers' copies of Claude Code, an organization can have developers sign in to it from the terminal or from VS Code. After sign-in, Claude Code treats the organization's console settings as managed settings. The console supplying them is the Enterprise Admin Console, whose Claude Code support Anthropic announced in beta on November 20, 2026, and an admin must enable the sign-in first.